**`usage` and `stats` in a Managed Agents session**

The `usage` object in a session returned by the Claude API's beta Get Session endpoint reports token counts, cache creation, active seconds, list cost and server tool requests. The list cost `amount` is a string. A separate `stats` object gives `active_seconds` and `duration_seconds`.

```json
"stats": {
  "active_seconds": 0,
  "duration_seconds": 0
},
"usage": {
  "active_seconds": 0,
  "cache_creation": {
    "ephemeral_1h_input_tokens": 0,
    "ephemeral_5m_input_tokens": 0
  },
  "cache_read_input_tokens": 0,
  "input_tokens": 0,
  "list_cost": {
    "amount": "2500",
    "currency": "USD"
  },
  "output_tokens": 0,
  "server_tool_use": {
    "web_fetch_requests": 0,
    "web_search_requests": 3
  }
}
```